Checking a restaurant or museum suggestion is easier when it is clear which blog, review or website it came from, and the same trail helps when more detail is needed later on. To get that trail in a travel itinerary, a user asks Claude to cite its sources, with wording like "Include sources for your recommendations—which blogs, reviews, or websites you're pulling from."